**Do I have to edit `enabledPlugins` by hand after installing a plugin?**

*And is a marketplace plugin on by default if none of my Claude Code settings mention it?*

No to both. `enabledPlugins` is the Claude Code setting that maps `plugin-name@marketplace-name` to a Boolean, and a marketplace plugin with no entry there at any scope stays off. You rarely need to write the entry yourself: when you install a marketplace plugin, Claude Code writes its entry from `defaultEnabled`. Later, when you enable or disable a plugin with `/plugin` or `claude plugin enable`, Claude Code writes the key for you.

The off-without-an-entry rule is for marketplace plugins. Plugins loaded another way, such as with `--plugin-dir`, turn on or off according to their own origin.